The `resource_details` object of an Access Transparency `anthropic_access` event names the message that an Anthropic reviewer viewed:

```json
"resource_details": { "type": "message", "id": "msg_0ExampleExampleExample" }
```

Its `id` is the same `msg_...` value that the Claude Messages API returns in the `id` field of every response body. Join `resource_details.id` against your own logs to locate the request. The join depends on earlier work: your application must already be logging each response `id`, or there is nothing to match.